While cleaning up accounts, a systems administrator at a hospitality group finds that someone who left months ago still has a Claude Enterprise login. He wonders what else is hiding: idle admin accounts, people skipping the company sign-in, connections nobody governs.

Silverfort uses the Claude Compliance API, the interface for monitoring Claude from security platforms, to map Claude identities and activity into its unified identity graph. That helps security teams investigate access and surface risks such as dormant privileged users, incomplete offboarding, SSO (single sign-on) bypass, public artifacts, exposed tunnel secrets, and ungoverned MCP servers.

The Compliance API is available to Claude Enterprise plans and Claude Platform customers. On Claude Enterprise, only the Primary Owner can enable it, from Organization settings > API. A key is created there with "+Create key", and the instance is then connected to Silverfort.